# Troubleshooting: Claude Code waits minutes before retrying through a Claude apps gateway

**Symptom.** A developer signed in through a Claude apps gateway sends a prompt, no answer arrives, and Claude Code waits a long time before trying again.

**Cause.** By default, the first attempt of a streaming request can wait 5 to 6 minutes for response headers.

**Fix.** Give Claude Code a first-byte deadline, a cap on how long that first attempt waits for headers. The variable is `CLAUDE_STREAM_FIRST_BYTE_TIMEOUT_MS`, and the developer's machine needs Claude Code v2.1.307 or later. It accepts a positive whole number of milliseconds and goes either in a gateway policy's `env` block or in the developer's shell. For a 60-second deadline:

```bash
export CLAUDE_STREAM_FIRST_BYTE_TIMEOUT_MS=60000
```

**Verify.** Ask the developer to launch Claude Code with debug logging, then look through the log for `[first-byte] no response headers`. That line shows the deadline fired.

**If new problems appear after tuning timeouts:**

- *Healthy requests are aborted and sent again.* The deadline may be shorter than the gateway's longest time to first byte, so requests with slow headers get cut off. Raise it above that time.
- *The turn ends with "No response from API".* One unanswered re-send can produce this error when `API_TIMEOUT_MS` is too close to the body idle timeout. Keep `API_TIMEOUT_MS` well above that timeout.
- *The turn ends with `Request timed out`.* Check whether someone lowered `API_TIMEOUT_MS` to speed up retries. If the gateway takes longer than that value to send the first bytes of a stream, the request times out, and so does each retry that waits as long.